A freelance illustrator has chosen the product on which his poster series will be printed, but the basic item is not enough. He wants to decide how the pieces are finished and see which extras go with them.

The Print.com connector for Claude, from Print.com BV, handles both parts in conversation. It lets him configure any Print.com product down to its finishing options, the choices about how the printed item is completed. Under its accessories and finishing feature, it also lets him discover relevant add-ons and add them to any product. Among the connector's tools is `get_product_accessories`. He can ask Claude which add-ons suit his posters, pick the ones he wants and settle the finish without leaving the chat.